When a research task calls for fundamentals and key performance indicators (KPIs) drawn from SEC filings, the data provider to connect in Claude for Financial Services is Daloopa. Claude reaches that high-quality data directly through a Model Context Protocol (MCP) connector. An organization needs Claude for Financial Services, plus a valid license to connect to Daloopa, before its analysts can access the connector.